**We've got several long-running sessions in Claude Managed Agents right now. Should I wait for them all to finish before I touch the agent's prompt? I'm nervous about breaking them.**

You don't have to wait. An update through `POST /v1/agents/{id}` that changes the agent adds a new immutable version instead of rewriting the existing one, and sessions already running on the old version are not broken by it. This safe iteration is one of the reasons agents are versioned. The new prompt reaches sessions created afterwards that resolve to the latest version, meaning those that pass the agent ID as a string or omit `version`. New sessions that pin an explicit version keep using that version.